Prompts are the user-controlled primitive of an MCP (Model Context Protocol) server. Each prompt is a predefined workflow, and it runs when a user decides to run it. The trigger is an interaction with the user interface, such as clicking a button, selecting a menu item or entering a slash command. Tools and resources differ in being controlled by the model and the app respectively.